Caching prompts for Claude on Amazon Bedrock's `bedrock-runtime` endpoint is possible, as long as you set the cache breakpoints explicitly yourself. Only the automatic form of caching is missing there. A request ported to this endpoint therefore needs explicit breakpoints in place of automatic prompt caching, the form controlled by the top-level `cache_control` field.